**An `ant` command that works for Claude Opus 5.6 but not Claude Haiku 4.5**

Swapping `global.anthropic.claude-opus-5-6` for `global.anthropic.claude-haiku-4-5-20251001-v1:0` in an `ant` CLI request to Amazon Bedrock can produce a 400 error. The cause is the API version. Claude Haiku 4.5 falls in the group numbered 4.6 or lower, and that group has no Bedrock support for `2026-10-21`, the version `ant` sends unless told otherwise. Move the request into a body passed on stdin, and in that body set `anthropic_version` to `bedrock-2023-05-31`.